**What `/scaffold-commerce-agent` leaves out and leaves on**

`/scaffold-commerce-agent`, in the commerce-builder plugin from anthropics/commerce-agents, generates no payment or order-placement code. The `checkout` tool renders the cart for the host's own flow. Two safeguards, fencing and provenance, come with the imported executor and runtime and stay on. The role's skills are copied into the project unchanged. The prompt, the tools, and the index are built once per process.